A system message event in Claude Managed Agents (beta, Claude API), which appends privileged context as a `role: "system"` turn, has strict placement rules in a Send Events request (`POST /v1/sessions/{session_id}/events`). At most one is allowed per request. It must be the final entry of the `events` array and come immediately after the `user.message`, `user.tool_result` or `user.custom_tool_result` it accompanies. Support is limited to models that accept mid-conversation system messages.